A help desk lead at a small college keeps every support request in RT (Request Tracker). She wants Claude to work with the tickets as they stand today, without her pasting exports into a chat, and she wonders whether anything links the two.

The RT (Request Tracker) plugin, listed in the Claude marketplace, does this. It is an MCP server, meaning it gives Claude a set of named tools such as `search_tickets` and `get_ticket`. It connects Claude to a live RT instance via the REST2 API, so the tickets it reaches are the ones in her running system.

She can find the listing at claude.com/marketplace/plugins/rt-request-tracker, which has an "Add to Claude" link. The listing describes the plugin as "MCP server for RT (Request Tracker) — search tickets, manage queues, add comments and replies, and update ticket fields."